**Reference card: the names behind tool approval in Claude Managed Agents (Java SDK)**

These terms appear when a Java program approves or refuses tool calls in a Managed Agents session, which is reached through `client.beta().sessions()`.

**Paused call.** A tool call that waits for the client's decision. Two situations produce one: `always_ask`, and `auto` when no determination was made.

**Tool-use event.** When `event.isAgentToolUse()` is true, `var call = event.asAgentToolUse()` exposes three useful values. `call.name()` identifies the tool for display, `call.id()` is what the confirmation refers to, and `call.evaluatedPermission()` shows whether the call is paused.

**`BetaManagedAgentsAgentEvaluatedPermission.ASK`.** The evaluated permission that marks a paused call. It is compared inside an `Optional`, never as the bare value:

```java
var ask = Optional.of(BetaManagedAgentsAgentEvaluatedPermission.ASK);
boolean paused = call.evaluatedPermission().equals(ask);
```

**`BetaManagedAgentsUserToolConfirmationEventParams`.** The event that carries the answer, imported from `com.anthropic.models.beta.sessions.events`. Its builder takes the tool-use event's ID and a result, which is either `Result.ALLOW` or `Result.DENY`:

```java
var refusal = BetaManagedAgentsUserToolConfirmationEventParams.builder()
    .toolUseId(call.id())
    .result(BetaManagedAgentsUserToolConfirmationEventParams.Result.DENY)
    .build();
```

**`approve(event)`.** The function that chooses between the two results. The SDK does not supply it; the developer writes it. It can put the question to a person or apply a rule of the developer's own. When the run is unattended, it should deny the call.